**Q: Zoom's React Native package is installed. How do I actually initialize it in my app?**

You import the `ZoomSDKProvider` component from `@zoom/meetingsdk-react-native` and wrap your app in it, passing settings through its `config` prop. This is the initialization step shown in the React Native setup guide of the Meeting SDK skill, part of the partner-built Zoom plugin in anthropics/knowledge-work-plugins on GitHub:

```tsx
import { ZoomSDKProvider } from '@zoom/meetingsdk-react-native';

<ZoomSDKProvider
  config={{
    jwtToken: '<MEETING_SDK_JWT>',
    domain: 'zoom.us',
    enableLog: true,
    logSize: 5,
  }}
>
  <App />
</ZoomSDKProvider>
```

Here `<App />` is the child of the provider, and `<MEETING_SDK_JWT>` is a placeholder for your Meeting SDK JWT.